**File operations are free, so are they also unlimited?**

*I figured that since Anthropic doesn't bill Files API uploads or deletes, I could run my migration script with as many workers as I like.*

Free and unthrottled are different things here. File-related API calls are limited to approximately 500 requests per minute, which works out to a little over 8 per second. The figure is approximate, so pace your workers below it rather than right at it. At that rate, uploading 10,000 files takes roughly 20 minutes.

If your workload needs more throughput, request a higher limit by contacting Anthropic sales at sales@anthropic.com.